Marisol builds internal tools for a market-research agency. She wants a helper agent that does routine lookups on a cheaper model than her main agent, with its own instructions and only a few tools.

An `AgentDefinition` in the Claude Agent SDK for Python describes exactly that kind of helper, called a sub-agent. It takes four fields. `description` tells the orchestrating main agent when to use this sub-agent. `prompt` is the sub-agent's system prompt. `tools` is its allowlist of tools. `model` is an optional override, and `"haiku"` gives a cheap and fast worker.

```python
AgentDefinition(
    description="Gathers raw information about a company...",
    prompt="You are a thorough research analyst...",
    tools=["mcp__research__search_company_news"],
    model="haiku",
)
```

The two text fields have different readers: Marisol writes `description` for the main agent and `prompt` for the sub-agent itself.